**The three recent models and their paths to Claude Sonnet 5.6**

Claude Sonnet 5.5, Claude Sonnet 5, and Claude Haiku 5.5 skip much of the cleanup that older models need when Messages API code moves to Claude Sonnet 5.6, but their task lists aren't identical.

Claude Sonnet 5 and Claude Haiku 5.5 have three additions in common. Forced tool use gives way to `auto` with strict tools. An advisor that the new model rejects gets replaced, and its advice should be expected in encrypted form. Batch requests are limited to 128,000 output tokens.

Claude Sonnet 5.5 takes the advisor and batch steps too, yet it stands alone twice. No other starting model is spared the forced tool use replacement, and no other is asked to move heavy traffic gradually on the Claude API.

Conversation state divides the three along a different line. Claude Sonnet 5 code replays stored conversations through the account that produced them, a step that applies to every starting model other than Claude Sonnet 5.5 and Claude Haiku 5.5. Those two models carry a separate instruction: when a migration step alters the system prompt or the tools, the change is applied in new conversations.

Two rules about history hold for all three, and for the older starting models as well. First, an application that sends thinking blocks back to Claude Sonnet 5.6 keeps earlier turns, the system prompt, and the tools unchanged. Thinking blocks are the parts of a response that carry the model's thinking. Second, a conversation that switches from one model to another is sent with its full history.